**Can I write `precision` and `recall` as top-level keys on each row and keep `grade: true` as the overall verdict?**

No. The report adapter for `/claude-api build-eval` evals reads per-case scores from `grade` and nowhere else, so top-level keys won't be picked up as scores. `grade` accepts a bool, a number or a `{metric_id: number}` dict, but once several metrics are declared in `_state.json`, only the dict works. A bare `true` would leave dashes in every metric column. Move the values inside, and fill in every declared id on every case:

```json
{"grade": {"precision": 1.0, "recall": 1.0, "specificity": 0.0}}
```

Judge rubrics can add their reasoning through an optional sibling of `grade`, `explanation: {metric_id: str}`.